**Can code post an event to a single thread?**

Threads inside a Claude Managed Agents (beta) session are mostly for reading. A program can list a thread's events or stream them through `sessions.threads.events`, and those two calls are all that resource provides. The SDK also has no method to create, update or delete a session thread. Code that needs to send events addresses the session, calling `client.beta.sessions.events.send` in Python and TypeScript or `Sessions.Events.Send` in Go.